# True or false: when a Claude feature needs a beta value

**"Cache diagnostics require a beta header."** False. On the first-party Claude API they are generally available, and including the `diagnostics` object is the whole opt-in.

**"A generally available feature works on every platform."** False, as cache diagnostics show. Amazon Bedrock and Google Cloud Vertex AI do not support them. On Claude Platform on AWS and Microsoft Foundry they are unconfirmed, which means nobody verified them either way, so test there before relying on them.

**"Fast mode on Claude Opus 5.5 works without a beta flag."** True. It is priced at $8 / $40 and no flag is sent.

**"Any Claude Opus 5.5 deployment on Microsoft Foundry can run fast mode."** False. Foundry offers it hosted on Azure only, and as a distinct deployment called `claude-opus-5-5-fast`.

**"History-editing enforcement is limited to some accounts on the newest models."** False for Claude Opus 5.6, Claude Sonnet 5.6, Claude Fable 5.2 and Claude Mythos 5.2, where it is enforced for every account. The beta `thinking-binding-controls-2026-08-01` is what enables the thinking block-binding controls, `thinking.block_binding` and `input_transformations`.

**"If that beta header is rejected, there is still a way forward."** True. The alternative is strip-and-retry, and it applies wherever the header is refused.

**"Sending `task-budgets-2026-03-13` enables task budgets on Amazon Bedrock."** False. A beta value cannot add a feature that a platform lacks. Task budgets are in beta on the Claude API, Claude Platform on AWS, Vertex AI and Foundry, and Bedrock does not support them.